**Briefing: what rfq-to-quote delivers and where it goes**

*Subject:* the outputs of rfq-to-quote, the skill in Anthropic's Claude for Manufacturing plugin that chains inquiry intake, data consolidation, a design step and quote building.

*Delivery rule.* Claude is instructed to print each document in the reply, in full. A saved copy is allowed as Word or Excel, never `.txt`, but a file cannot replace the reply. The person reads the reply, and a document that exists only on disk has been neither seen nor checked. A record passed to another skill is saved and summarised instead of pasted as raw YAML. The name on an approval is asked for and never lifted from the account.

*Order of documents.*

1. The intake form
2. The open questions, as sendable text
3. The provisional recommendation, with what would change it
4. The geometry estimate for each line, or the reason none exists
5. The customer-facing quote
6. The internal cost-basis sheet
7. The assumptions and exclusions list

*Inside the internal sheet.* An hours-basis table covers each operation: rung (the level of the hours ladder used), path, cutting-data basis, setup and run, range, variance and drivers. The sheet is also where a cheaper manufacturing method suggested by the estimating model is recorded, under `cost_down_proposals`. That suggestion never goes to the customer.

*The Sales command-center page.* Alongside the documents, the skill produces a page of commercial performance for the period, which carries the intake record and the quote by reference. It is an artifact that gets placed, and producing it writes nothing to any system.